**How would I size up a follow-up question when Claude's previous answer came with reasoning attached?**

*Python SDK, Claude Opus 5.6.*

Pass the whole exchange to `client.messages.count_tokens` with adaptive thinking set. The assistant turn's `content` is a list: a `thinking` block carrying `thinking` and `signature` fields, then a `text` block.

```python
import anthropic

client = anthropic.Anthropic()

response = client.messages.count_tokens(
    model="claude-opus-5-6",
    thinking={"type": "adaptive"},
    messages=[
        {
            "role": "user",
            "content": "Are there an infinite number of prime numbers such that n mod 4 == 3?",
        },
        {
            "role": "assistant",
            "content": [
                {
                    "type": "thinking",
                    "thinking": "This is a nice number theory question. Let's think about it step by step...",
                    "signature": "EuYBCkQYAiJAgCs1le6/Pol5Z4/JMomVOouGrWdhYNsH3ukzUECbB6iWrSQtsQuRHJID6lWV...",
                },
                {
                    "type": "text",
                    "text": "Yes, there are infinitely many prime numbers p such that p mod 4 = 3...",
                },
            ],
        },
        {"role": "user", "content": "Can you write a formal proof?"},
    ],
)

print(response.json())
```

The output looks like `{ "input_tokens": 88 }`, which is an estimate. Earlier-turn thinking counts on models that keep all prior turns and is stripped on models that keep only the last turn.